The mobile developers at a food delivery startup keep finding sample requests in the backend's reference that no longer match the server. Their backend lead, Oskar, decides to have Claude refresh the docs in each pull request that changes endpoints, and he needs wording for the instructions.

Claude Code Action's solutions guide supplies a prompt in its documentation sync example:

```
This PR modifies API endpoints. Please:

1. Review the API changes in src/api and src/routes
2. Update API.md to document any new or changed endpoints
3. Ensure OpenAPI spec is updated if needed
4. Update example requests/responses

Use standard REST API documentation format.
Commit any documentation updates to this PR branch.
```

Claude is told to review the two source folders, then revise API.md. The OpenAPI spec is updated only if needed. Step 4 addresses the stale samples that bothered the mobile team. The last line asks for the updates to be committed to the pull request's own branch.